A language-tutoring chat app hits 429 errors as lessons get longer. Each turn resends the tutor's instructions, a grammar reference, the definitions of its quiz tools, and everything said so far. The developer has started trimming old messages to stay under the Claude API's input tokens per minute (ITPM) limit.

Prompt caching addresses this without deleting context, because tokens read from the cache do not count toward the default ITPM limits. The content worth caching is whatever repeats:

- system instructions and prompts
- large context documents
- tool definitions
- conversation history

All four appear in the tutor's requests. After caching them, the developer can watch the cache hit rate on the Usage page of the Claude Console (`platform.claude.com/spending/api-usage`) and tune the caching strategy. Effective caching can substantially raise throughput with the rate limits unchanged.